# Incident write-up: a cost analyst was able to sign in as Admin on Claude Platform on AWS

**What happened.** An analyst who needed token and cost figures for Claude Platform on AWS (Claude operated by Anthropic and reached through an AWS account) reported being able to enter the Claude Console as Admin.

**How sign-in works.** AWS IAM federates access to the Claude Console. The analyst assumed an IAM role holding the `aws-external-anthropic:AssumeConsole` permission, opened the Claude Platform on AWS page in the AWS Console, selected **Admin** from the two choices, **Admin** and **Developer**, and clicked **Sign in**.

**Cause.** The role had two statements. One allowed `AssumeConsole` with a condition setting `aws-external-anthropic:Capability` to `developer`. An older one allowed `aws-external-anthropic:*`. The wildcard covers `AssumeConsole` with no condition, and any statement that allows the permission without the `Capability` condition permits both roles.

**Exposure.** Developer would have been enough, since it gives read access to usage, cost, and rate limit information. Admin opens all Console pages and settings offered on Claude Platform on AWS. On pages such as **Workspaces**, **Agents**, and **Credential vaults**, IAM policies still determined what the analyst could view or manage, as they do for either role. IAM action checks did not apply everywhere, though. The **Usage**, **Cost**, **Logs**, and **Spend limits** pages and the **HIPAA compliance** card skip the AWS gateway, where those checks happen, and send their requests straight to Anthropic. As Admin, the analyst could therefore read **Logs** and set monthly spend limits.

**Fix.** The wildcard statement was removed. `AssumeConsole` now appears only in the statement conditioned on `aws-external-anthropic:Capability` with the value `developer`.